Someone who wants to update the Claude mobile app by hand on an Android device follows a procedure that comes from Google, which the Claude Help Center lays out in five steps. All five take place in one app, from opening it to tapping the final "Update" button. That app, used for manual updates of Claude for Android, is the Google Play Store.